# Access and Consent in the Claude for Manufacturing custom-connector Skill

A connector gives software access to a plant's systems, and the `custom-connector` skill in Anthropic's Claude for Manufacturing plugin limits that access in several ways.

The first limit concerns the account. The skill calls for a dedicated integration user and never someone's personal login, because access can then be revoked without locking a person out. Authentication is by tokens and OAuth only; a password is never used. The scope granted is the narrowest one that does the job.

The second limit concerns writing. In the skill's words, "A write path is never assumed, only granted." A connector begins read-only. If a write is genuinely required, Claude proposes it, names its scope, and proceeds only on explicit approval. The rest of the plugin follows this same draft-and-approve rule, and a connector gets no exception for being infrastructure rather than a skill output.

The third limit concerns the secret itself. Credentials are not pasted, typed or read back in the conversation. They go into connector settings on the customer's side, through the customer's own secure path. When someone pastes one anyway, the skill tells Claude to say plainly that it should be rotated because it touched the transcript, and that nothing was done with it. Claude refers to it as "the key you pasted," repeats no part of it, and checks the reply for any run of eight or more of its characters before sending.

Consent also governs Tier 6 of the skill's seven-tier access ladder, which is screen automation. The skill recommends against that tier by default, and nothing is built there until the customer has explicitly accepted its fragility with full information.